The portfolio-rebalance-review skill in Anthropic's Claude for Financial Advisors plugin makes Claude's own tools the test of whether a system is connected. A system counts as connected and callable when its tools appear in Claude's tool list or come back from a `ToolSearch` run on the system's own name. In sessions that offer `ToolSearch`, a system's tools can be held back until it loads them, so the skill directs a search by name for every system the review reads whose tools aren't yet listed, the analytics platform included. In sessions without `ToolSearch`, nothing is held back and the tool list is complete.